**Why Zoom refuses a plain HTTP endpoint**

Zoom rejects HTTP endpoints, so a Team Chat app deployed over plain HTTP can fail in production even though it worked on the developer's machine. That explanation comes from the Zoom plugin's Team Chat troubleshooting guide, part of a partner-built plugin in the anthropics/knowledge-work-plugins repository. The requirement it draws for production deployments is firm: they must be served over HTTPS.